A script at a marketing-analytics firm loops over a dozen Claude workspaces to unhook them from the company's Google Cloud bucket. The first call fails with `workspace_policy_violation`, and the developer starts rechecking workspace IDs.

The organization's policy is the place to look. The script uses the Claude Platform Admin API to detach customer-owned storage for Enterprise Frontier Safeguards (EFS, in beta), the bucket that holds each workspace's Sealed Safety Data. A detach can return `workspace_policy_violation` under either of two policies: one that requires customer-owned storage, or one that requires Anthropic Human Review to be off.

Change the policy first, then rerun the detach. The detach sets each storage field naming the bucket (`safeguards_storage`, `transcripts_storage`, or both) to type `internal`. Setting `human_review` to type `enabled` in the same request matters too, because Anthropic can refuse a detach that leaves Anthropic Human Review off.